**Estimating how much Java code the enum removal touches**

How much editing the move to Claude Java SDK v3 (API version `2026-10-21`) needs for removed enums depends largely on beta usage. `TextBlockParam` already held its `type` as a builder-filled `JsonValue`, and required single-value fields elsewhere now follow it. An optional `type`, like the one on `BetaManagedAgentsBashToolConfigParams`, still uses an enum and can stay. Search for imports of these packages, which hold nearly all the changes: `agents`, `deploymentruns`, `deployments`, `dreams`, `environments`, `memorystores`, `sessions`, `userprofiles` and `vaults`, all inside `com.anthropic.models.beta`.